Four pages of house style rules for a newspaper's copy-editing agent live inside one escaped string in a config file, and nobody dares touch it. The developer also isn't sure which other settings the agent still lacks.

Both problems ease in the Claude Console agent builder for Claude Managed Agents, which is in beta. The builder steps through each field of an agent definition:

- model and system prompt
- MCP servers
- tools
- skills

In the model and system prompt field, the developer picks a model and writes the system prompt, the agent's standing instructions, in a full-width editor, where long style rules stay readable. Because the builder presents MCP servers, tools and skills as well, the developer sees every part of the definition and can decide which ones the copy-editing agent needs.